A dropdown in a comic-lettering studio's internal tool lets editors choose which model powers their layout agent, and the developer needs valid entries to fill it. The agent runs on Claude Managed Agents (beta on the Claude API and Claude Platform on AWS, header `managed-agents-2026-04-01`), which supports five model families:

- **Claude Fable:** `claude-fable-5-2`, `claude-fable-5-1`, `claude-fable-5`
- **Claude Mythos:** `claude-mythos-5-2`, `claude-mythos-5-1`, `claude-mythos-5`, `claude-mythos-preview`
- **Claude Opus:** `claude-opus-5-6`, `claude-opus-5-5`, `claude-opus-5`, `claude-opus-4-8`, `claude-opus-4-7`, `claude-opus-4-6`, `claude-opus-4-5-20251101`
- **Claude Sonnet:** `claude-sonnet-5-6`, `claude-sonnet-5-5`, `claude-sonnet-5`, `claude-sonnet-4-6`
- **Claude Haiku:** `claude-haiku-5-5`, `claude-haiku-4-5-20251001`

Version numbers use hyphens in the IDs, so Claude Opus 5.6 is `claude-opus-5-6` and Claude Fable 5.2 is `claude-fable-5-2`. Two entries carry a date suffix that has to be copied in full: `claude-opus-4-5-20251101` and `claude-haiku-4-5-20251001`.